**Q: Can the Anthropic Rust SDK validate a plugin marketplace, and does it matter whether I have an archive or a repository?**

Yes, and each form has its own method. Both are on the beta accessor `client.beta().organization().plugin_marketplaces()`.

For an archive, call `validate_archive(PluginMarketplaceValidateArchiveParams)`, which sends `POST /v1/organizations/plugin_marketplaces/validate_archive`. For a repository, call `validate_repository(PluginMarketplaceValidateRepositoryParams)`, which sends `POST /v1/organizations/plugin_marketplaces/validate_repository`. Neither path contains a `marketplace_id`. The two methods take different params structs but return the same type, `BetaPluginMarketplaceValidationReport`.

```rust
// archive_params: PluginMarketplaceValidateArchiveParams
client.beta().organization().plugin_marketplaces().validate_archive(archive_params).await

// repo_params: PluginMarketplaceValidateRepositoryParams
client.beta().organization().plugin_marketplaces().validate_repository(repo_params).await
```